**What a contributor owes after submitting code to the Anthropic SDK for Rust**

The Anthropic SDK for Rust gives Rust applications access to the Claude API, and Anthropic, PBC owns and manages the project. Anthropic requires a signed Individual Contributor License Agreement, version 2.2, from each contributor. The text is in CLA.md in the GitHub repository anthropics/anthropic-sdk-rust. In it, a "Contribution" is an original work of authorship, including a modification or addition to existing work, that someone intentionally submits to Anthropic for inclusion in, or documentation of, its products.

Two parts of the agreement describe a contributor's position once work has been handed over.

Section 6, titled Support and Warranties, limits what Anthropic expects. Contributors are not expected to support their Contributions beyond whatever extent they want to. A contributor may offer support at no cost, may charge a fee for it, or may offer none. The same clause addresses warranties. Contributions are provided on an "AS IS" basis, with no warranties or conditions of any kind, whether express or implied. The agreement names four examples without limiting itself to them: title, non-infringement, merchantability, and fitness for a particular purpose. This disclaimer has two exceptions, since it applies unless applicable law requires otherwise or something different has been agreed to in writing.

Section 8, titled Notification, creates a duty. Elsewhere in the agreement, contributors make representations, which are statements such as being legally entitled to grant the license and each Contribution being their original creation. Under section 8 they agree to tell Anthropic about any facts or circumstances they become aware of that would make those representations inaccurate in any respect.

Support is therefore optional under the agreement, while reporting an inaccurate representation is something the contributor has agreed to do.